**Tradeoffs of `events.list` polling in Claude Managed Agents**

Polling with `events.list` (`client.beta.sessions.events.list` in the Python SDK) follows a Claude Managed Agents session by fetching its events repeatedly. The approach is stateless and survives process restarts. It also composes cleanly with webhook handlers and queue workers that don't want to hold connections open. The costs are latency and hidden progress. You see nothing new until the next poll, so the poll interval bounds how quickly feedback arrives, and a long turn looks like silence until it's done.